A brewery starts its distribution agent from three places: a web form, a Monday job in Amazon EventBridge Scheduler and a script that a sales rep runs. The agent was updated to `{"type": "always_ask"}`, the permission policy that holds each tool call for a person's approval. Sessions from the web form now wait, but those from the other two don't.

With Claude Managed Agents on Amazon Bedrock (beta), such an update misses two kinds of new session: those that name an older agent version, and those that override the agent's tools. Here the Monday job names the previous version, and the script supplies its own tools.

Reviewing every place that starts sessions is part of the change. The developer points the job at the new version and adds `always_ask` to the script's override, on the toolset's `default_config.permission_policy` and on each `configs` entry naming another policy.